**My coworker says she shared her Claude plugin with me. Where does it end up, and is it mine to keep?**

A plugin that another member of your organization shares with you appears in your list of plugins, at claude.ai/customize/plugins/yours, alongside the ones you installed yourself.

It may or may not be active when it arrives. Some shares can arrive turned on, while others stay off until you enable them. If hers is off, open the plugin and turn it on.

As for keeping it, the plugin stays in your list for as long as she shares it, so its place there depends on her continuing to share. Sharing a plugin with specific people is available on Team and Enterprise plans.